The desktop support lead at a game studio notices artists logging in to Claude Desktop with their own accounts on company machines. He also wants to adjust a few app settings without scheduling a fleet-wide rollout. Claude Enterprise covers both. Admins can set the most-used Claude Desktop settings with no device management push, and Owners manage Claude Desktop settings in Organization settings, in beta as of November 5, 2026. To help prevent shadow IT, admins can block personal and other outside Claude accounts in Claude Desktop on managed computers. If the studio also wants Claude used only in certain project directories, Owners can limit which workspace folders people can use with Claude.